# Design note: where Claude sits in the MongoDB RAG chatbot

**Subject.** The Python chatbot from the Claude Cookbook tutorial on building a RAG (retrieval-augmented generation) system with Claude and MongoDB, published March 6, 2024, and run in Google Colab.

**Division of work.** Three services share each query. VoyageAI's embedding model converts the user's query string into a vector. A MongoDB vector search uses that vector to fetch relevant articles from the knowledge base. Claude, specifically `claude-opus-5-5`, is the base model that receives the query plus the fetched material and writes the response.

**Access to Claude.** The `anthropic` library supplies the client. The Claude API key comes from the settings page on the official Anthropic website and is read from Colab secrets with `userdata` from `google.colab`:

```python
import anthropic

client = anthropic.Client(api_key=userdata.get("ANTHROPIC_API_KEY"))
```

**Prompt layout.** The request separates a fixed role from the content that changes with each question. In the call below, `query` is the user's question and `search_result` is the retrieved articles formatted as text.

```python
response = client.messages.create(
    model="claude-opus-5-5",
    max_tokens=1024,
    system="You are Venture Captital Tech Analyst with access to some tech company articles and information. You use the information you are given to provide advice.",
    messages=[{
        "role": "user",
        "content": "Answer this user query: " + query
        + " with the following context: " + search_result,
    }],
)
```

The `system` parameter holds the role: a Venture Capital Tech Analyst who can draw on tech company articles and bases advice on what it is given. The retrieved context is not placed there. It is appended to the question inside the user message, after the words " with the following context: ". The `max_tokens=1024` setting is the maximum token limit for the generated response.